**Q: Broadcasts from my Linux Zoom Video SDK bot go through, but commands aimed at one participant sometimes fail. What's behind that?**

A: The Zoom plugin's troubleshooting notes for the Linux command channel point to the user pointer. A targeted send passes a pointer to the recipient as the first argument of `sendCommand`, and that pointer may be stale if the user has disconnected. The notes recommend switching to a broadcast, which passes `nullptr` in place of a user and which they describe as more reliable. A broadcast addresses all participants rather than one. In the comparison below, `cmdChannel` is the command channel object and `msg` is the message string:

```cpp
// More reliable — broadcast to all
cmdChannel->sendCommand(nullptr, msg.c_str());

// Risky — user pointer may be stale
cmdChannel->sendCommand(userPtr, msg.c_str());
```